**Meaning of the `errored` type**

`errored` marks a request in a Claude Message Batch that ran into an error, so no message was created for it. Invalid requests and internal server errors are among the possible causes. Such a request isn't billed. Details sit in `result.error`, which is set to the Claude API's standard error shape. With the Python SDK:

```python
import anthropic

client = anthropic.Anthropic()

for result in client.messages.batches.results("msgbatch_01HkcTjaV5uDC8jWR4ZsDV8d"):
    outcome = result.result
    if outcome.type == "errored":
        print(result.custom_id, outcome.error)
```